**My Create key dialog has fewer fields than my coworker's. Is something broken?**

*We were both making Anthropic API keys, and her form in the Claude Console had options that mine didn't show. Should I report it?*

There's no need, because the form isn't the same for everyone. The Create key dialog in the Claude Console can include four fields: Name, Expires, Linked account, and Scope. Which of them you see depends on your organization and on your role, so two people can get different versions.

Fill in the fields that appear for you, create the key, and copy it straight away, since the full key is displayed only once.